The create-agent response in Claude Managed Agents (beta) echoes your configuration and fills in defaults for the `model` fields that you omit. It also adds `id`, `type`, `version` and three timestamps. This excerpt comes from an agent created with `model="claude-opus-5-6"` in the Python SDK:

```json
{
  "id": "agent_01HqR2k7vXbZ9mNpL3wYcT8f",
  "type": "agent",
  "model": {
    "id": "claude-opus-5-6",
    "effort": { "type": "medium" },
    "speed": "standard"
  },
  "version": 1,
  "created_at": "2026-04-03T18:24:10.412Z",
  "updated_at": "2026-04-03T18:24:10.412Z",
  "archived_at": null
}
```